Sending model requests to Amazon Bedrock or Google Cloud's Agent Platform adds hosts to a Claude Code self-hosted runner's egress rules, and a runner that uses neither can skip them. The runner must reach the provider on port 443 for the requests themselves, for model lookups and to renew credentials. In self-hosted environments (public beta, Team and Enterprise plans), those provider endpoints include names such as `aiplatform.googleapis.com` or `bedrock-runtime.us-east-1.amazonaws.com`.